`allow_mcp_servers` is a flag in the `limited` networking config of a Claude Managed Agents (beta) cloud environment, and its default is `false`. Setting it to `true` allows outbound access to the MCP server endpoints configured on the agent, on top of the hosts named in `allowed_hosts`, the environment's list of reachable hosts. A Python SDK example:

```python
environment = client.beta.environments.create(
    name="api-access",
    config={
        "type": "cloud",
        "networking": {
            "type": "limited",
            "allowed_hosts": ["api.example.com"],
            "allow_mcp_servers": True,
        },
    },
)
```